**Q: After updating a Claude Tag Bundle's plugins, what comes back? And must I scrub deleted plugins from the list before I send it?**

The update returns the same kind of object as a read: type `bundle_plugins`, with `bundle_id` and `plugin_ids`. After an update, `plugin_ids` holds the new list.

```json
{
  "type": "bundle_plugins",
  "bundle_id": "capp_011CZkZjLP1cWxj5EtMmdgbq",
  "plugin_ids": ["plugin_01Hq3vX8kZcN2mB7pR4tY9wL", "plugin_01Mr2wP7sU3aJ8vX5cY6nS9t"]
}
```

Scrubbing isn't required. The list can include plugins that don't load, deleted ones among them, and an update can send those entries back. An ID in `plugin_ids` therefore doesn't prove that the plugin loads in Slack. This applies to the Claude Tag API, which is in beta for Claude Enterprise organizations only.